**Can Claude run code in batch jobs, and do those tool calls cost something different?**

Yes, it can, and the tool calls cost the same. The code execution tool, which lets Claude run Bash commands and manipulate files in a sandboxed container, can be included in Messages Batches API requests. Its tool calls there are priced the same as in regular Messages API requests.

The usual code execution pricing therefore applies. It is free beyond token costs when `web_search_20260209` or `web_fetch_20260209` (or a later version) is in the request. Otherwise it is billed by execution time: each organization gets 1,550 free hours per month, and additional usage costs $0.05 USD per hour, per container.